**Annotated snippet: a Python model registry entry for Claude Mythos 5.2**

An application that tracks models in one place can describe Claude Mythos 5.2 as follows. The dictionary keys are the application's own names and are not Claude API parameters.

```python
MYTHOS_5_2 = {
    "ids": {
        "claude_api": "claude-mythos-5-2",
        "bedrock_runtime": "global.anthropic.claude-mythos-5-2",
        "gcp_google_managed": "claude-mythos-5-2",
        "foundry": "claude-mythos-5-2",
        "gcp_anthropic_managed": "claude-mythos-5-2",
    },
    "usd_per_mtok": {
        "input": 8, "output": 40,
        "cache_write_5m": 10, "cache_write_1h": 16,
        "cache_read": 0.20,
    },
    "batch_discount": 0.50,
    "inputs": ["text", "image"],
    "outputs": ["text"],
    "context_tokens": "1M",
}
```

The `ids` block has five entries because verified organizations can reach the model on five platforms: the Claude API, Amazon Bedrock (bedrock-runtime), Microsoft Foundry, and Claude Models on Google Cloud in its Google managed and Anthropic managed forms. Four entries repeat one string. Bedrock alone adds the `global.anthropic.` prefix, which is why the ID is looked up by platform.

The `usd_per_mtok` block holds dollars per million tokens. Prompt cache writes have two rates depending on cache duration, $10 for five minutes and $16 for one hour, both above the $8 input rate. A cache read costs $0.20. The `batch_discount` value reflects the Batch API, which halves input and output prices.

The `inputs` and `outputs` lists record that Mythos 5.2 accepts text and images but replies only in text, so a feature that needs a generated image cannot be routed here.

For `context_tokens`, any word-based estimate should use about 555k words, or 2.5M Unicode characters, per 1M tokens. That ratio belongs to the tokenizer introduced with Claude Opus 4.7. The figure of about 750k words describes models from before that tokenizer.